**Claude Sonnet 3.7: deprecated but still usable, or completely gone?**

Gone. Anthropic retired Claude Sonnet 3.7, model ID `claude-3-7-sonnet-20250219`, on February 19, 2026, and from that date all requests to it returned an error. Retrying or changing request parameters was not the fix, because the cause was the model's retirement. The recommended upgrade was Claude Sonnet 4.6, so an application needed to move its calls to that model. One route stayed open for a specific group: researchers could request ongoing access to Claude Sonnet 3.7 through the External Researcher Access Program.